Fourteen tools make up the tool list of one SaaS coupon plugin in the Claude marketplace. Grouped by the noun in their names, offers appear in `search_offers` and `reveal_offer`; coupons in `connect_coupon_provider`, `list_my_coupons` and `publish_coupon`; products in `get_product`, `submit_product` and `update_product`; and proof in `connect_proof_point` and `update_proof_config`. The remaining four are `create_review`, `list_categories`, `list_wishes` and `submit_feedback`. The plugin that lists them is Dealpuffin.